A code execution run that ends with an error while Claude is fetching pages may have made more web fetch calls than the request allowed. In the Claude Messages API, the allowance comes from the web fetch tool's `max_uses` parameter, and the symptom of passing it depends on where the call originated. Calls from code execution end that run with an error. Direct calls produce a `web_fetch_tool_result` that is an error, and its error code is `max_uses_exceeded`.